Reporting code that counts explicit admin approvals in a Claude Enterprise organization cannot rely on request status alone. A member's request for a higher limit also ends favorably when some other admin action raises that member's limit, or when Anthropic support raises a limit for the organization. The Spend Limits API labels all three outcomes the same way and returns a `null` `spend_summary` for each. That shared status value is `approved`.